**My customer's admin asked whether Anthropic can see their bucket policy, tags and lifecycle rules after connecting storage for EFS. What do I tell them?**

Yes, the verify role can read all three. Anthropic uses that role for "Test setup" and later checks of a customer-held Amazon S3 bucket in Claude Platform's Enterprise Frontier Safeguards (EFS). Its read access to bucket settings includes:

- `s3:GetBucketPolicy` for the bucket policy
- `s3:GetBucketTagging` for tags
- `s3:GetLifecycleConfiguration` for lifecycle rules
- `s3:GetBucketVersioning`, `s3:GetEncryptionConfiguration` and `s3:GetBucketPublicAccessBlock`
- `s3:GetIntelligentTieringConfiguration`

That list is partial, as the policy has further configuration reads such as `s3:GetBucketLocation` and `s3:GetReplicationConfiguration`. The role can also list the `inventory/*` and `safeguards-data/inventory/*` prefixes, where S3 delivers the bucket's inventory reports.